**Turning Claude off everywhere in Slack, including direct messages**

To stop Claude in Slack for an entire Claude organization, with channels and direct messages both off, a channel-level control isn't enough. On the Team plan, **Respond in channels** doesn't affect one-to-one direct messages from members who have connected a Claude account. The organization-wide control is in Claude Tag admin settings: go to `claude.ai/admin-settings/claude-tag` and turn off the switch at the top of the page, **Enable Claude Tag in Slack**.